Getting an agent ready to work in a particular development environment takes one command, run after navigating to the project directory:

```
claude
```

That starts a session in which the project's structure is analyzed and its framework and language patterns are identified. The command belongs to Claude Code, which works in the terminal or IDE. Anthropic's claude.com article on the benefits of agentic coding puts the installation that comes beforehand at just minutes.